**Average cost per run looks fine, but three sessions ate most of last week's spend. Which limits should I set?**

For agent loops where a few runs are very costly, set two limits. The first is a Claude Managed Agents session budget, which applies to an individual session. Its amount is in cents, so "500" means $5. The second is a workspace spend limit, which is the backstop for both kinds of cost lever on the Claude Platform: free wins such as prompt caching, and tradeoffs such as effort and model choice. Session budgets are themselves a tradeoff lever, exchanging cost for intelligence, so check task quality after you set one.